Dmitri's script asks for his media company's Claude add-ons and gets no more than 20 per call, although he knows there are many more. Collecting them in small batches takes more requests than he would like.

Twenty is the default page size of the List Plugins endpoint in the Claude API, `GET /v1/organizations/plugins`. The optional `limit` query parameter sets the number of items per page. It defaults to `20` and accepts values from `1` to `100`, so the largest page that Dmitri can request is 100 Plugins:

```bash
curl 'https://api.anthropic.com/v1/organizations/plugins?limit=100' \
    -H 'anthropic-version: 2026-10-21' \
    -H "Authorization: Bearer $ANTHROPIC_API_KEY"
```

A page may hold fewer than `limit` Plugins, so he still follows the `next_page` token until it is null. The Plugins API requires Claude Enterprise and excludes Claude Platform (Claude Console) organizations and organizations with HIPAA readiness enabled.